Ratehub Mortgage, a plugin in the Claude marketplace, covers both fixed and variable mortgage rates in Canada. According to its listing, it instantly finds the lowest rates of each kind from the Big Banks and from top mortgage lenders. The listing also says that the rates it compares are real-time and that users can set the options side by side to find the best rate for their budget.